# Comparing the "get" and "list" tools of the Pennylane connector

Pennylane, the accounting and financial management platform for SMEs and their accounting firms, has a connector for Claude in the claude.com marketplace. Its listing names 24 tools in two families: 16 begin with `get_` and eight begin with `list_`.

**Subjects with a matching name in both families**

| "get" tool | "list" tool |
|---|---|
| `get_customer` | `list_customers` |
| `get_customer_invoice` | `list_customer_invoices` |
| `get_product` | `list_products` |
| `get_supplier_invoice` | `list_supplier_invoices` |
| `get_supplier_payment` | `list_supplier_payments` |

These five pairs account for five tools in each family.

**The other eleven "get" tools** are `get_changelog`, `get_company`, `get_context`, `get_entry`, `get_financial_report`, `get_journal`, `get_ledger_account`, `get_supplier`, `get_tax_returns`, `get_transaction` and `get_vat_returns`.

**The other three "list" tools** are `list_accounts`, `list_customer_payments` and `list_ledger_entry_lines`.

The two families are not mirror images. Suppliers appear by name in `get_supplier` with no matching "list" tool among the 24, whereas customers have both forms. Payments show the opposite pattern: supplier payments have a tool in each family, and customer payments appear only in `list_customer_payments`.

What the families share is that both prefixes are verbs of reading. None of the 24 names refers to writing, which agrees with the connector's stated limits: it is unable to create, modify or delete Pennylane data, and it has no ability to move money.